**Long Session's hooks fire only at session start, yes?**

No, session start is one of three events. The Long Session plugin on the Claude marketplace includes three hooks, each of which runs at a different moment. `SessionStart` runs when a session starts. `UserPromptSubmit` runs when a prompt is submitted. `PostToolUse` runs after a tool call. Two of the three therefore run during a session rather than at its opening. These hooks ship in Long Session together with `budget`, which checks configured files against size budgets, and `handoff`, which writes or updates a handoff document.